**When Claude Tag can't be limited to chosen channels**

Turning Claude off everywhere in Slack and back on for a few channels works only if the organization has separate switches for each workspace and channel. The label on the **Slack** page of the Claude Tag settings tells you which case applies: **Respond in all channels** means the method is available, and **Respond in channels** means it isn't. In the second case, Claude is excluded by channel name through **Blocked channel patterns**, found on the **Advanced** tab of the **Slack** page and of each workspace's page.